`stop_details` is the object that describes a streaming refusal in the Claude Messages API. It holds two descriptive fields, `category` and `explanation`, and it is delivered on the `message_delta` event together with `stop_reason` `"refusal"`. That stop reason means that a safety classifier stopped the response while it streamed. A `message_stop` event follows and ends the stream. Either descriptive field can be `null`.